**Ruby, Claude streaming: can I turn off the cutoff for a stream that goes quiet?**

You can. In the Anthropic Ruby SDK, a stream that has already started fails by default once 5 minutes pass with no data. The `stream_idle_timeout` option controls that limit. It takes a number of seconds, or `nil` for no limit, and goes either on the client or in a call's `request_options`:

```ruby
anthropic = Anthropic::Client.new(stream_idle_timeout: nil)

stream = anthropic.messages.stream(
  max_tokens: 1024,
  messages: [{role: "user", content: "Write a short story."}],
  model: Anthropic::Model::CLAUDE_OPUS_5_6
)
stream.text.each { |text| print(text) }
```

Check your `timeout` setting too. If you've set `timeout` on the client or in `request_options`, any stream that runs longer than that value is ended, so removing the idle limit doesn't lift that cap.